No protected health information (PHI) may go into a tool schema definition. That warning accompanies a Claude API capability that is otherwise HIPAA eligible: validating the parameters of Claude's tool calls against a developer's JSON Schema. The capability is named strict tool use and is activated by `strict: true`. Being eligible does not lift the restriction, because compiled schemas are cached apart from messages and lack the same PHI protections.